**Q: What did Claude Code 2.1.86 do to cut token usage?**

Three changes in Claude Code 2.1.86 reduced token and context use. The Read tool switched to a compact line-number format and now deduplicates unchanged re-reads. When you mention a file with `@`, its raw string content is no longer JSON-escaped, which lowers the token overhead of the mention. Skill descriptions in the `/skills` listing were capped at 250 characters to reduce context usage.

The same release also changed the `/skills` menu to sort alphabetically. That change was made for easier scanning.